**Q: Why can't the MCP Core Maintainers just vote at the meeting and be done? A week feels slow.**

SEP-3398, the Model Context Protocol release-cycle proposal accepted 2026-10-14, sets a seven-day vote so that Core Maintainers can take part across time zones and those who missed the meeting have a defined chance to vote. Approval needs a majority of the eligible group, which prevents a small meeting turnout from accepting a proposal. The cost is that enough maintainers must participate before each deadline. There is one exception on timing: for emergency changes during hard freeze, the primary release manager may shorten the seven days after notifying all eligible Core Maintainers of the deadline and reason, but more than half must still vote yes.